**`date_format` in the `get_current_datetime` tool schema**

`date_format` is the string argument of the example `get_current_datetime` tool for Claude, and it specifies the format of the returned datetime with Python's strftime format codes. Its `"default"` value is `"%Y-%m-%d %H:%M:%S"`. The `"required"` list in the tool's `input_schema`, the JSON schema that describes the arguments, is empty, so no argument is required.

```python
"properties": {
    "date_format": {
        "type": "string",
        "default": "%Y-%m-%d %H:%M:%S"
    }
},
"required": []
```